The Provider Hook Pattern is an example in the React Native Meeting SDK skill of the partner-built Zoom plugin, which lives in the GitHub repository anthropics/knowledge-work-plugins. It pulls two names from the `@zoom/meetingsdk-react-native` package in one line: the provider, `ZoomSDKProvider`, and the hook, `useZoom`.

```tsx
import { ZoomSDKProvider, useZoom } from '@zoom/meetingsdk-react-native';
```

Its opening advice reads "Use wrapper context consistently." The wrapper is the object that a component gets back from `useZoom()`.